A user who submits a non-English contract for review against their negotiation playbook should expect a question from Claude under the instructions of Anthropic's Legal Productivity Plugin. After pointing out that the document is in another language, Claude is to ask whether a translation is wanted or whether the review should be done in the original language. The rule appears among the notes of the plugin's `/review-contract` skill.